**The thumbnail shortcut that gives 1568x882**

Multiplying both sides of a 1920x1080 screenshot by 1568/1920 yields 1568x882, and it is tempting to treat that as the size a standard-tier Claude model (any model besides Claude 4.7 and later) sees. That size costs 56 × 32 = 1792 visual tokens, the Claude API's unit of image cost, against a cap of 1568. The size actually used is 1456x819, at 52 × 30 = 1560 tokens. Compute the target from both constraints, since Claude resizes to the largest aspect-preserving size within the edge limit and the token limit together.